**Q: I'm new to SSH remote sessions in Claude Desktop. Is Claude Code still running on my laptop and just reaching over SSH to edit files?**

No. When you start an SSH remote session in Claude Desktop, the Claude Code engine runs on the SSH host, the machine you connect to. It does not run on your device. This has two consequences. First, it changes where MCP servers and hooks run, so you can't assume they execute on your laptop as they would in a local Code session. Second, it changes which of their files and secrets reach the host. For MCP servers, the location depends on how each one was added, so check that before assuming where a server or its credentials end up.